Pydantic models (Python) and Zod schemas (TypeScript) get special treatment from the Claude SDKs when used for structured outputs, the feature that holds Claude's output to a JSON schema. If the model or schema carries a constraint that the Claude API does not support, such as `maximum` or `maxLength`, the SDK removes it from the schema sent to the API and validates it client-side. The handling stops there: a raw schema placed in `output_config` is sent unchanged.